**I added `fallbacks` to the body of my cURL request for Claude Fable 5.2 and figured the parameter alone switches the feature on. Am I missing a piece?**

Yes, a header. Refusal fallbacks, which re-run a declined request on another model within the same call, are a beta feature. Whenever a Claude API request uses beta features, the `anthropic-beta` header is required, with the beta feature IDs as its value:

```bash
curl https://api.anthropic.com/v1/messages \
  -H "Content-Type: application/json" \
  -H "x-api-key: $ANTHROPIC_API_KEY" \
  -H "anthropic-version: 2026-10-21" \
  -H "anthropic-beta: server-side-fallback-2026-07-01" \
  -d '{"model":"claude-fable-5-2","max_tokens":16000,"fallbacks":[{"model":"claude-opus-4-8"}],"messages":[{"role":"user","content":"Hello"}]}'
```

This array form also accepts `server-side-fallback-2026-06-01`, while any other `server-side-fallback-*` value returns a 400. The Batches API rejects `fallbacks`, and the parameter is unavailable on Amazon Bedrock, Vertex AI and Microsoft Foundry. Requests that use no beta feature don't need `anthropic-beta`.